An IT administrator, Farid, kept getting tickets about background Claude Code sessions failing with `Could not resolve authentication method`, even though the developers' credentials were fine. Some of them exported a gateway address in their shells.

These sessions belong to agent view, a research preview opened with `claude agents`, where a supervisor starts and restarts the sessions' processes. Claude Code v2.1.174 fixed the spurious error. Background sessions stopped inheriting gateway endpoint variables such as `ANTHROPIC_BASE_URL` from the supervisor's launch shell, and the supervisor began supplying a fresh credential snapshot to pre-warmed workers. Farid's remedy is to update the team to v2.1.174 or later.

A later release adjusted gateway handling. From v2.1.203, an `ANTHROPIC_BASE_URL` exported in the dispatching shell reached sessions dispatched from it into that same directory, when the supervisor shared that gateway environment.